A bakery owner is nervous about letting an assistant touch her social accounts. She worries that a holiday-hours announcement might go live the moment Claude sends it to HubSpot, before she has a last look.

The HubSpot staging reference in the canva-creator skill, from Anthropic's small-business plugin, has a fixed rule on this. When Claude creates a social post through `POST /marketing/v3/social/posts`, the `status` field is always `"SCHEDULED"` and never `"PUBLISHED"`:

```
"status": "SCHEDULED"
```

A scheduled post waits in the HubSpot queue until the time in its `scheduledAt` field, which must be in the future. It will publish automatically at that point, and until then the baker can cancel or edit it in HubSpot. The reference states the rule twice, once in the post-creation instructions and again in its field table.